**Decision guide: do you want a sample or the whole list?**

List endpoints of the Claude Admin API, which administers an Anthropic organization, return results in pages. Before choosing a client, decide how many items the task needs.

**A quick look at up to ten entries from a terminal.** Use the `ant` CLI:

```bash
ant beta:organization:users list --limit 10
```

Here `--limit` is a ceiling on the output. That holds for the `ant beta:organization` lists of members, invites, workspaces, workspace members and API keys. It is an exception: on most `ant` list commands `--limit` sets the page size and `--max-items` is the cap.

**One raw HTTP response to inspect.** Use curl against `GET /v1/organizations/users?limit=10`. Every request yields one page, and following the cursor to later pages is your job.

**One page inside a PHP admin screen.** Call `$client->beta->organization->users->list(limit: 10)` and read `->getItems()`, which contains that page's items and nothing further.

**Every item, without writing cursor logic.** Use an SDK's auto-paging. Python, TypeScript, C#, Go, Java, PHP, Ruby and Rust all offer it. PHP's version of it, `->pagingEachItem()`, requires SDK 0.55.0 or later.

The Python SDK is a poor fit for sampling unless the loop stops itself. In `client.beta.organization.users.list(limit=10)`, the 10 sizes each page and does not bound the total, so the iterator continues through the remaining pages.

| Client | Effect of a limit of 10 on the member list |
| --- | --- |
| Python iterator | Pages of 10, all fetched |
| curl | One page per request |
| `ant` CLI | At most 10 results |